Years of reviewing defensive code have given Hollis a habit of commenting "check this value first". Now reading a change to the Anthropic SDK for Python, he notices a function that uses a server reply without inspecting it and starts typing the usual note.

`REVIEW.md` in anthropics/anthropic-sdk-python tells him to hold it. Reviewers don't report a missing runtime check of an API response, a missing runtime type check of input the caller's types cover, or missing client-side validation, and they don't suggest one as an idiom or for robustness.

There are two exceptions. One is a value that decides a security or permission question. The other is reading into an error body that may not be an object, where that read would otherwise throw; the fields it reads still pass through as-is. The same list also rules out reporting what an application can do to its own process, credentials or telemetry.